A finance director is asked to approve a plan in which the company would assemble its own hardware and staff to run top AI models in its data center. He wants to know what makes such a project hard and whether there is another route.

Anthropic lists three obstacles to standing up the AI infrastructure needed to run the most capable models on premises. It requires specialized expertise, it takes years of effort, and it adds ongoing operational complexity. According to Anthropic, Claude via AWS AI Factories removes these barriers. Under that offering, AWS deploys and operates the AI infrastructure as a dedicated deployment at the customer's site, while the customer provides data center space, power, and cooling. The director's company would still host the equipment, but building and running it would fall to AWS.